After adding an import to his `webhook.ts`, Arjun sends a test POST with `curl`. The command succeeds, yet Claude shows no sign of the message. His server is a custom Claude Code channel, an MCP server that pushes events into a session (channels are in research preview). The first check is to run `/mcp` inside the session and look at the server's status. A `failed` status usually points to a dependency or import error in the server file.

To read the actual error, he restarts Claude Code with debugging on:

```bash
claude --debug --dangerously-load-development-channels server:webhook
```

The server's stderr trace then appears in the debug log at `~/.claude/debug/<session-id>.txt`. Here `webhook` is the server's name in his MCP config, and the development flag is needed because custom channels aren't on the approved allowlist.